Several fixes have landed in the Claude Agent SDK for Python since the previous version shipped, and Amara, a maintainer, needs the project's history file brought up to date. She has two questions: where the new entry belongs, and what it should be drawn from.

The `generate-changelog` command in the anthropics/claude-agent-sdk-python repository, kept at `.claude/commands/generate-changelog.md`, settles both. For placement, it tells Claude to add a new section for the new version at the top of CHANGELOG.md, "right after the '# Changelog' heading", so the newest release comes ahead of the older ones. For material, it tells Claude to review the recent commits and merged pull requests since the last release and to generate meaningful changelog content from them. The last release is therefore the starting point of the review.